All Claude Tag organizations get their identity tokens from one issuer, `https://identity.anthropic.com/agents`. A Google Cloud workload identity pool that trusts this issuer and tests nothing else therefore lets in other organizations' agents as well as yours. Google allows such a provider to exist, and no check catches the gap for you. What closes it is the subject check required by every Claude Tag connection type, which on Google Cloud is an attribute condition on `assertion.sub`.